**`SECURITY_REVIEW_MODEL` and `SG_AGENTIC_MODEL`**

`SECURITY_REVIEW_MODEL` and `SG_AGENTIC_MODEL` select the models that Claude Code's security-guidance plugin uses for its vulnerability reviews. `SECURITY_REVIEW_MODEL` sets the model for the end-of-turn review, which examines the diff of what changed during a turn. `SG_AGENTIC_MODEL` sets the model for the commit review, the deeper agentic pass on Claude's commits. With neither one set, both reviews run on a Claude Opus model.